**Q: `agentpolicy` exits 2 with `no config at ...`. Is this because I ran it outside the `openshell-policy/` directory of claude-quickstarts?**

Probably, yes. The tool has to run from `openshell-policy/` or have `AGENTPOLICY_CONFIG` set, and it exits with code 2 when it finds no config. The refusal is deliberate. Running on defaults would mean reading and writing a ledger, the record of policy decisions, that no dispatcher uses. Either change into the demo directory or set the variable yourself. The demo's make targets set it to the copy under `state/demo/`:

```
AGENTPOLICY_CONFIG=state/demo/agentpolicy.yaml
```